# Three Ways Hackathon Winners Planned Before Coding

Three prize-winning projects from Anthropic's Built with Opus 4.7 Claude Code hackathon began with a planning phase, though each took a different shape.

| Project | Builder | Planning work | Timing |
|---|---|---|---|
| Maieutic (third place) | Paula Vásquez-Henríquez | Design spec and technical spec | Two days, before any code |
| ARIA (Best Use of Claude Managed Agents) | Idriss Benguezzou and Adam Hnaien | GitHub Project board of milestones, issues and acceptance criteria | All of the second day, before any code |
| MaestrIA ("Keep Thinking" Prize) | Benjamin Torralbo | Specs, staged action plan and security model, designed by Claude Code | Before writing any feature |

Maieutic is an IDE that makes students describe a program in plain language before coding, and Vásquez-Henríquez applied the same rule to herself: specify before you build. "Those two days of spec felt slow at the time, there's real pressure in a hackathon to start shipping immediately, but they were what let the rest of the week move fast," she said.

ARIA is a factory maintenance system. Its builders, an industrial-software engineer from France and a self-taught engineering student, had met in the event's teammate-finding Discord channel. Hnaien's summary was that "One day of planning let us spend the rest of the week executing, not improvising."

Torralbo, new to programming, asked Claude Code to draft the plans for his home repair app. The security model he requested covered input sanitization against prompt injection, rate limiting, origin validation, and Zod schemas as the single source of truth. He then reviewed each feature diff by diff.